**I assumed the value-creation command in the private-equity plugin of Anthropic's financial-services repository only produces a 100-day plan. Is that all it asks Claude for?**

No, the 100-day plan is one of three components. The command, in the anthropics/financial-services GitHub repository, gives Claude this instruction:

```
Load the `value-creation-plan` skill and structure a value creation roadmap with EBITDA bridge, 100-day plan, and KPI dashboard.
```

Claude is told first to load the skill named `value-creation-plan`, and then to structure a roadmap containing an EBITDA (earnings before interest, taxes, depreciation and amortization) bridge, a 100-day plan and a KPI (key performance indicator) dashboard. The roadmap is meant for the period after an acquisition. The repository says that every output is staged for human sign-off and that users are responsible for verifying outputs.